**Can the Claude API hold the conversation for me?**

*Resending the full history each turn feels wasteful. Is there a server-side option, and how long does it keep things?*

Message threads, a beta feature of the Claude API, do this. With a thread, the API keeps the conversation, so each later request sends just the new messages. Without one, the Messages API is stateless and needs the whole history every time.

A thread is best-effort and short-lived, so don't treat it as long-term storage. Two time limits matter:

- Design for the thread to expire 5 minutes after the last response that the API stored.
- Every thread is deleted by the API no more than 1 hour after it was last used.

Your application should therefore hold its own copy of the conversation.